**Is there something on the Claude marketplace for working with Zoho PageSense? I'm new to this and not sure what it would even be called.**

Yes. The Claude marketplace lists Zoho PageSense as an MCP connector, which is an integration that gives an AI assistant a set of tools for working with an outside service. The listing also calls it the Zoho PageSense MCP Server. According to that listing, it lets AI assistants analyze and optimize website experiences using natural language, and it describes the same ability as analyzing and optimizing website visitor behavior. You ask in ordinary words, and the assistant works with Zoho PageSense through the connector. The marketplace page for it has an "Add to Claude" link.